A reviewer at a property-listing company is asked to approve the access rules for a new encryption key used with Claude. He wants a quick map of who gets which permissions.

The sample AWS KMS key policy for customer-managed encryption keys (CMEK) on Claude Platform on AWS has three `Allow` statements:

| Sid | Principal | Actions |
| --- | --- | --- |
| `AccountRootAdmin` | `arn:aws:iam::<AWS_ACCOUNT_ID>:root` | `kms:*` |
| `AllowClaudePlatformOnAWSCrypto` | `aws-external-anthropic.amazonaws.com` | `kms:Encrypt`, `kms:Decrypt`, `kms:GenerateDataKey` |
| `AllowClaudePlatformOnAWSDescribe` | `aws-external-anthropic.amazonaws.com` | `kms:DescribeKey` |

The first statement covers the account root. The other two cover the same AWS service principal, with `kms:DescribeKey` in a statement of its own. He should check that every `<AWS_ACCOUNT_ID>` was replaced with the ID of the AWS account that hosts the organization.